The people-report skill in the human-resources plugin of Anthropic's knowledge-work-plugins repository tells Claude to work in five steps. Claude first works out what question the user is trying to answer. It then identifies the right data, which may be uploaded, pasted or pulled from an HRIS (a human resources information system). Step three is analysis with appropriate statistical methods, step four is presenting findings with context and caveats, and step five is recommending specific actions based on the data.